**Q: I assumed the worker-classification skill in Anthropic's employment-legal plugin would interview me one question at a time, like a chatbot. Is that how the intake goes?**

No. Step 1, information gathering, instructs Claude to put all the intake questions in a single block instead of dripping them out one by one. Claude is also told to explain briefly why it is asking, on the reasoning that attorneys give better answers when they understand what a question is testing.

After sending the block, Claude waits for responses before it moves on. An attorney does not have to answer everything. Any question left unanswered gets noted as a gap, because missing facts affect the classification analysis of the proposed engagement.